A fitness-coaching startup is moving its chatbot to Claude Platform on AWS. The bot condenses each member's conversation at the end of a training week, and the prototype did this with a Claude Mythos model on the Claude API.

The weekly condensing is on-demand compaction, where a Messages API request with the `compaction` parameter and the `compact-2026-09-04` beta returns a summary block. Claude Platform on AWS offers it in beta for Claude Fable 5.2, Fable 5.1, Fable 5, Opus 5.6, Opus 5.5, Opus 5, Opus 4.8, Opus 4.7, Opus 4.6, Sonnet 5.6, Sonnet 5.5, Sonnet 5, Sonnet 4.6, and Haiku 5.5.

No Mythos model is listed for the feature on that platform. To keep weekly summaries after the move, the startup should select one of the Fable, Opus, Sonnet, or Haiku models named above.